`ghcr.io/anthropics/devcontainer-features/claude-code:1` is the reference that adds the Claude Code Dev Container Feature, which installs the Claude Code CLI globally, to a dev container. The reference goes in the `features` block of `devcontainer.json` as a key, and its value is an empty object. The example usage from the anthropics/devcontainer-features repository looks like this:

```json
"features": {
    "ghcr.io/anthropics/devcontainer-features/claude-code:1": {}
}
```